While his trivia-question writer works through a request, a developer would like to follow along on a web page and nudge the agent from there. His self-hosted Claude Managed Agents Compose stack (development only) is already running with the release's mock sign-in provider.

The console on his server does both. In a browser on the same machine he opens `http://127.0.0.1:8400/` and clicks **Continue with SSO**. He chooses **alice**, the demo administrator, then selects **Sessions** in the sidebar and picks the session he started with the `ant` CLI.

The session page updates as the agent works, and he can send the agent a message from it. Because the mock provider issues an administrator's token to anyone who reaches it, he keeps only throwaway data in this stack.